**Q:** Every Go sample I've copied for Claude Managed Agents builds the agent and environment in code. So calling the SDK's create methods is the intended way to manage them, right?

**A:** Not as the default. The recommended approach is to describe your agents and environments in files, keep those files under version control, and sync them with `ant apply`, a command of the Anthropic CLI (`ant`).

Creating them from Go, through `client.Beta.Agents.New` and `client.Beta.Environments.New`, is meant for cases where you must provision programmatically. Even then, in production the agent create call belongs in setup and never in the request path. With either approach, agents are persistent: your application keeps the agent's ID and passes it whenever it starts a session.